Cashiers at a hardware store chain ask a counter-side assistant things like how many paint cans a room needs, with a customer waiting. For speed, the developer runs Claude Sonnet 5 at `low` effort. Aisle lookups are fine, but estimates involving several walls, windows and two coats sometimes skip a step.

On Claude Sonnet 5, `low` effort should be reserved for short, scoped tasks and latency-sensitive workloads that are not intelligence-sensitive. Moderately complex tasks carry some risk of under-thinking at that level. The usual remedy for shallow reasoning is raising the effort parameter to `high` or `xhigh`.

Because the checkout line forces `low` for latency, the developer can add targeted guidance to the estimate prompt instead:

```text
This task involves multistep reasoning. Think carefully through the problem before responding.
```